**Editing a conversation midway and getting a 400 error**

Some applications swap the `tools` list, rewrite `system`, or alter earlier turns between requests, then return the model's thinking blocks along with the history. With Claude Haiku 5.5 (released October 7, 2026), that pattern can end in a 400 error. If the history was left untouched and code migrated from Claude Haiku 4.5 still fails, look at what else the request carries. Setting `top_k`, `top_p`, or `temperature` can trigger the error, and so can assistant message prefill.